When members of an organization have Chat and Cowork unified turned on, a plugin's use in their Cowork sessions has its own object in the Claude organization Analytics API. That object covers Cowork-session use of the plugin recorded while members had it turned on. An analyst looking for this data should look for the object named `AnalyticsPluginChatCoworkUnifiedMetrics`.